Taking Write and Edit away from a Claude Code subagent leaves Bash, MCP tools, and every other available tool in place. This definition does that with the `disallowedTools` field:

```yaml
---
name: no-writes
description: Inherits the available tools except file writes
disallowedTools: Write, Edit
---
```

Bash is itself a route to modifying files. For that reason, file changes remain possible even for a subagent limited to four tools with `tools: Read, Grep, Glob, Bash`.